No IDs have to be copied when setting up the assistant-ui × Claude Managed Agents quickstart, because the app looks them up in `claude-lock.json`. That file records two resources: a cloud environment that already has pandas, and an opus agent configured with the spreadsheet-analyst prompt, the custom tool `show_chart`, and `always_ask` on bash. Both resources and the lock file come from one command of the `ant` CLI, version 1.30 or newer: `ant apply agents environments`.